**Q: I keep seeing "math-olympiad" among the Claude plugins. What does it actually do?**

The math-olympiad skill (version 0.1.0) ships in the math-olympiad plugin of Anthropic's GitHub repository anthropics/claude-plugins-official. It solves competition math problems, such as those from the IMO, Putnam, USAMO and AIME, by pure reasoning with no tools. Afterwards a verifier in a fresh context attacks the proof adversarially, testing it against specific failure patterns instead of following a generic "check logic" instruction.

Its confidence is meant to be calibrated: the skill says "no confident solution" rather than bluff. When verification passes and LaTeX is available, it also produces a clean PDF of the result.